**A feature flag that silenced tests at Anthropic**

Roughly 44 tests on a new Anthropic service stopped firing after a feature flag was switched on one morning, and a colleague reported it to on-call CI engineer Sachin Malhotra at 10pm. The fix was a revert of the flag, which Malhotra asked the colleague to make. Three minutes afterward a Slack message confirmed that the skip rules were gone and the error rate had returned to baseline. The diagnosis, the judgment that reverting was safe and the confirmation all came from Claude, working through Claude Tag, as Malhotra described on August 18, 2026.